An internal IT helper is set up so that a person approves shell commands. A technician pastes in a snippet saved on a Windows laptop, and the agent's command is rejected outright. Nobody was asked to approve it.

Under the `always_ask` permission policy, a self-hosted Claude Managed Agents server denies a `bash` call without prompting when the command contains certain invisible or control characters. Some of those characters can hide text, which is why the server refuses the call. Windows line endings and pasted non-breaking spaces are likely causes, and the technician's snippet could contain either.

The fix is to have the agent write any invisible or control characters in the command as escape sequences.